A marketing director has been told to nominate someone on her team to lead AI adoption. She is considering a survey or a skills test and worries neither will surface the right person.

Andy Fang, co-founder and CTO of DoorDash, described a simpler method on Office Hours with Boris Cherny: give people the tools and see who naturally picks them up. He observed that the most "AI-pilled" people tend to find the work fun, and that those are the people you want. They become visible on their own, for instance through Slack channels, because they can't help sharing their enthusiasm with peers. As a result, he said, finding a champion hadn't been that hard for DoorDash, especially on the non-technical side; on the technical side, people had naturally become power users. The director could hand out access and notice who starts talking about it.